The Skills Extension for the Model Context Protocol (MCP), defined in SEP-2640 (created 2026-04-23, Final status), is a convention for serving Agent Skills over MCP. It builds on the Resources primitive that MCP already has. In its terms, a skill is a directory of files, at minimum a `SKILL.md`, that gives an agent structured workflow instructions. SEP-2640 records the accepted design, and the current MCP specification governs where the protocol changed afterward.